"Get meeting recordings" is a Zoom Cloud Recording endpoint whose granular OAuth scope is `cloud_recording:read:list_recording_files`, according to the granular scopes reference in the partner-built Zoom plugin of Anthropic's knowledge-work-plugins repository. "List all recordings" uses `cloud_recording:read:list_user_recordings`. Both scopes also have `:admin` and `:master` variants. "List an account's recordings" has no unsuffixed scope and appears only with `cloud_recording:read:list_account_recordings:admin` and `cloud_recording:read:list_account_recordings:master`.